**Q: My Claude Code status line uses colors and a clickable link across two lines, and now and then it turns into garbage characters. Is my script broken?**

Not necessarily. The status line is the bar at the bottom of Claude Code that shows whatever your configured shell script prints. Complex escape sequences in that output, such as ANSI color codes and OSC 8 links (the sequences that make text a clickable hyperlink), can occasionally produce garbled output when they overlap with other UI updates. Your layout raises the odds: a multi-line status line with escape codes is more prone to rendering issues than a single line of plain text. If the corruption bothers you, try reducing the script to plain text output.